# Briefing: cautions for teams adopting math-proof

**Subject:** math-proof, Anthropic's Claude Code plugin with two skills for research-level mathematics, `solo` (one long turn in the user's session) and `siege` (rounds of sub-agents led by a judge).

**Code runs locally.** The `siege` judge runs model-written Python on the user's machine by way of Claude Code's shell tool. Either skill can run unattended from a problem file:

```
claude -p "/math-proof:siege problem.md" --model claude-opus-5-5 --effort high \
  --dangerously-skip-permissions
```

The plugin's README restricts `--dangerously-skip-permissions` to a disposable container or VM with a non-root user. Anywhere else, it says to approve the judge's commands by hand.

**Settings reach beyond the plugin.** Setup calls for three `"env"` entries. `CLAUDE_CODE_MAX_OUTPUT_TOKENS` at "128000" allows long responses. `CLAUDE_CODE_DISABLE_BACKGROUND_TASKS` at "1" keeps sub-agents in the foreground. `CLAUDE_ASYNC_AGENT_STALL_TIMEOUT_MS` at "14400000" gives a silent worker four hours before cut-off. They apply to every session reading the file. Placing them in `.claude/settings.json` in the run directory, in place of `~/.claude/settings.json`, confines them to that directory, and they should be removed once the plugin is no longer in use.

**Progress can be followed through files.** During a siege, `state.md` in the run folder gives the current round. Should the judge prove its goal and then set out after a stronger one, the established result is copied into `result-so-far.md`.

**The output needs a critical reader.** Both skills end with `proof.md`, which the README describes as the model's own account. Results cited from the literature are quoted from memory, and Claude Code's web tools are switched off for the run. The README's instruction is to "read it critically."